Capping a Claude workspace's web search rate through the Rate Limits API allows a single measure, `tool_uses_per_second`, because that is all a `web_search` group takes. Batch traffic likewise has one settable measure: a `batch` group takes `requests_per_minute` and nothing else. Model traffic offers more choice. For a `model_group` you can cap `tokens_per_day`, `tokens_per_minute`, `requests_per_minute`, `output_tokens_per_minute`, `input_tokens_per_minute`, or `input_tokens_per_minute_cache_aware`. Before building a Set Workspace Rate Limits request (unavailable on Claude Platform on AWS), read the entry's `group.type` to learn which of these sets applies.